Customers keep asking Helen when the Model Context Protocol (MCP) add-on she co-maintains will stop changing. It has been in real use for months, and she wants to know what proof she needs in order to lock its behavior down.

Her extension is in Beta, and the target is Stable, where behavior is fixed within a protocol revision. During Beta, she keeps a public list of known implementations and the feedback received from them. Moving to Stable takes a second Extensions Track SEP, a proposal of the same type that brought the extension into Beta. It needs two independent, interoperating implementations, one client-side and one server-side, plus a conformance scenario. Two servers with no client would not satisfy that.

An alternative exit exists: a Standards Track SEP promotes the extension into the core specification instead.